A new graduate student has been asked to design small proteins that stick to a target domain, and she wants to see the order of work before booking any GPU time. The binder-gauntlet step catalogue, `steps.md` in Anthropic's `anthropics/life-sciences` GitHub repository, lays out the design-and-screen loop for miniprotein binders as numbered steps and says which hardware each one needs. The first five are:

- Step 0, target preparation, runs on CPU.
- Step 1, backbone generation, runs on GPU.
- Step 2, sequence design, is light GPU work.
- Step 3, complex re-prediction, runs on GPU and takes the bulk of the time.
- Step 4, scoring, pose agreement and clustering, runs on CPU.

From this list she can see that most of her GPU booking will go to step 3, and that steps 0 and 4 need no GPU.